The support queue at Owen's accounting startup keeps receiving tickets that say only "the calculation failed." His app shows that one message for every problem when Claude tries to run Python, so nobody can tell the cases apart.

The Claude Messages API gives him a code to sort by. When the code execution tool fails, the `content` of the `code_execution_tool_result` block is a `code_execution_tool_result_error`, and its `error_code` is one of four values: `invalid_tool_input`, `unavailable`, `too_many_requests`, or `execution_time_exceeded`. This error object holds only `type` and `error_code`, so any friendly wording is Owen's to write.

He tallies the codes in Python, where `message` is the parsed response:

```python
from collections import Counter

failures = Counter()
for block in message["content"]:
    if block["type"] == "code_execution_tool_result":
        c = block["content"]
        if c["type"] == "code_execution_tool_result_error":
            failures[c["error_code"]] += 1
```